**Q: I know the customer's work email. Can I pass it along so the Claude approval page preselects that account?**

No. Your app has no way to choose the account that the Linked billing approval page uses (Linked billing is a beta feature of Claude Platform OAuth). The OpenID Connect parameter `login_hint` has no effect on it, and neither does `prompt=select_account`. The page on `auth.claude.com` uses the Claude account signed in to the browser, displays which one that is, and lets the person switch, for example from a personal account to a work account. Tell customers to check the account shown before they continue. The page can also ask someone who is already signed in to sign in again.